Cleanup code at the end of a test run might need to dispose of the Claude Managed Agents session it created. Only the session's ID is required, available as `session.id` on the object returned at creation. The Ruby SDK's beta method for this deletion is `client.beta.sessions.delete`:

```ruby
session = client.beta.sessions.create(
  agent: agent.id,
  environment_id: environment.id,
  async_tools: {type: "enabled"}
)

client.beta.sessions.delete(session.id)
```